**Comparison: Security Benchmarks and eSentire's Production Work**

When eSentire, a managed detection and response provider, selected a model for its Atlas investigation platform, standard cybersecurity benchmarks had become saturated and leading models were scoring near-perfect. The eSentire case study on claude.com contrasts those tests with live work.

| | Standard benchmark | eSentire investigation |
|---|---|---|
| Problem | Defined | A detection event plus telemetry sources |
| Answer | Verifiable | None predefined |
| Setting | Controlled environment | Live customer environments |
| Demand on the model | Solve a known problem | Choose tools, interpret contradictory evidence, reach a verdict |

eSentire evaluated multiple models on real-world security scenarios. Claude gave the highest performance for complex security reasoning and excelled at orchestrating multi-tool workflows while keeping an investigation coherent. Dustin Hillard, eSentire's CPTO, said that benchmarks measure whether a model can solve a known problem in a controlled environment, and that his company needed Claude "to solve unknown problems in live customer environments, thousands of times a day, with expert-level depth on every single one." He said Opus 4.6 is meeting that challenge.

Ambiguous cases show the gap most clearly. In an identity compromise where the attacker's activity overlaps a legitimate user's normal behavior, the agent has to weigh timing, geography, user agent strings, and email forwarding rules. The case study says Claude Opus 4.6 consistently handles such cases at a level matching eSentire's best human investigators.

To judge quality, eSentire uses continuous production evaluation, in which senior security operations center experts independently review a sample of the agent's cases. Across more than 500 adjudicated outcomes, the agent aligned with them on the final verdict above 90% of the time, and it outperformed junior analysts under the same methodology.